**Q: Curious about the method in the Claude Cookbook's latency notebook. How does it order the optimizations, and what stops a "faster" result that's actually worse?**

It goes technique by technique. After building a latency eval (a test of how long responses take) for a sample agent on the Claude API, the notebook applies a single technique at a time instead of switching them all on together.

The guard against worse answers is a quality check: the notebook confirms that output quality stays above a threshold. Speed and quality are therefore both part of the exercise. To see the process in action, run the notebook at https://platform.claude.com/cookbook/latency-optimization-latency-optimization.